**I run Claude Code from shell scripts with `-p`. If I set `CLAUDE_AX_SCREEN_READER=1` in my profile, will my scripts' output change? Or do I need it to make `-p` readable?**

Neither. That variable turns on Claude Code's screen reader mode, which replaces boxes, progress animations, and in-place redraws in the terminal interface with labeled, linear text. The mode has no effect on non-interactive mode, which is what the `-p` flag starts.

Non-interactive mode writes plain text already, and it stays available as an alternative for scripting. You can keep the variable in your shell profile for your interactive sessions without altering what `claude -p` does.